Six kinds of issue get a row in the escalation matrix of the AI Governance plugin from Anthropic's claude-for-legal repository: a new use case at each of the standard, elevated and high risk tiers, a vendor AI incident, a regulator inquiry and employee AI misuse. Every row has columns for "Handle at", "Escalate to" and "When". Above the matrix are fields for the team, the vendor relationship owner and the AI risk owner (CISO, CPO, GC or a dedicated role). This is the Governance team and escalation section of the `ai-governance-legal` practice profile template.